Teams whose infrastructure is Kubernetes, and who want a Claude Managed Agents session's tool calls to execute there, have a specific route for the beta self-hosted sandboxes feature. A worker can be built on any sandboxing platform, yet for Kubernetes the direction is to use the Helm chart, covered in Anthropic's instructions on running sandboxes on Kubernetes.